**Besides `api.anthropic.com`, what does Claude Code need for login, updates, and connectors in a HIPAA setup?**

For an organization preparing for the HIPAA configuration on Claude Enterprise, allow these hosts over HTTPS on port 443:

* `claude.ai`, `claude.com`, and `platform.claude.com` handle sign-in and token refresh.
* `downloads.claude.ai` serves the native installer and its updates.
* `mcp-proxy.anthropic.com` is for connectors from claude.ai.

That list isn't everything. Browser sign-in has hosts of its own. Claude Desktop needs additional hosts for the Code tab and Cowork. Installs through npm or Homebrew check other hosts for updates, and features such as plugin installs also have their own hosts.